Leaving a git worktree session in Claude Code takes you back to the original directory, with the worktree either kept or removed. Removal has a safeguard in Manual mode from v2.1.327 onward: you are asked first when the worktree holds unpushed commits or files listed by `git status`. The tool that does this is `ExitWorktree`. It is unavailable to any subagent already running in a working directory of its own, for example one set to `isolation: worktree`.